An engineering manager is about to let a junior developer build a Claude Code plugin with AI help, and she asks what guidance and checks Claude will draw on along the way.

The core principles of `/plugin-dev:create-plugin`, part of the plugin-dev toolkit in anthropics/claude-plugins-official, spell this out. Claude is told to load plugin-dev skills with the Skill tool when they are needed, for example plugin-structure, hook-development and agent-development. For AI-assisted development it is told to use three specialized agents: agent-creator, plugin-validator and skill-reviewer.

Three further principles shape the work. Claude should apply patterns taken from plugin-dev's own implementation. It should follow progressive disclosure, meaning lean skills with the detail placed in references and examples. And it should track progress through every phase with TodoWrite, which gives the junior developer a running list of what is done.